**The agent says it finished the report. The self-hosted worker uploads that to Anthropic for me to download, right?**

It doesn't. In Claude Managed Agents (beta), a self-hosted worker never uploads final deliverables. The report stays at whatever path the agent wrote it to, which is typically somewhere under the worker's working directory, so look there.

You may be thinking of Anthropic's cloud sandboxes, where the session's system prompt tells the agent to copy final deliverables into `/mnt/session/outputs`. Self-hosted sandboxes have no such directory, and on self-hosted environments the system prompt leaves that instruction out.